**Q: Typing out every path feels tedious. Is there any real downside to always pointing `ant apply` at the whole repo?**

Yes: it can apply files that were never meant for Claude. The Anthropic CLI's `ant apply` creates and updates Claude Managed Agents resources, and on a directory walk it applies whatever looks like one. Other tools use the same names. Claude Code plugins overlap with them, conda uses `environment.yml`, and Kubernetes projects often have a `deployments/` directory. A cloned repository can also contain look-alike files that you have never read, and those would be applied too.

Name the files you wrote instead:

```sh
ant apply agents/summarizer.md environments/cloud.yaml
```

Pass `.` or a directory only when you really want the whole tree. A coding agent should do so only when its user asks for that.